**Q: Steps to move a Linked billing customer to another Claude org?**

With Linked billing in the Claude Platform OAuth beta, there are three:

1. Unlink the customer. Skip this if they already unlinked your app themselves on their Linked platforms page.
2. Send them through approval again, reusing the same user profile (their `uprof_…` record in your organization) and the same scope. The person approving chooses the other organization.
3. Replace the stored `connection_id` with the new one. If you use the customer's OAuth tokens, save the new tokens too.

Once that's done, the Claude Console shows the profile as **Linked** again, this time through the other organization.